# Walkthrough: the life of a deployment budget in the Python SDK

Follow one scheduled deployment in Claude Managed Agents (beta, header `managed-agents-2026-04-01`) through four budget states. The deployment starts a research agent's session every morning, and `client` is an Anthropic Python client.

**State 1: adding a cap.** The deployment already exists, so the budget goes in through an update.

```python
updated_deployment = client.beta.deployments.update(
    deployment.id,
    budget={
        "type": "limit",
        "max_list_cost": {"amount": "2000", "currency": "USD"},
    },
)
print(updated_deployment.budget.max_list_cost.amount)  # 2000
```

`amount` is a string counted in cents, which makes `"2000"` equal to $20. The printed value confirms what was stored.

**State 2: hitting the cap.** One morning the session's own list cost reaches that figure. It pauses with `budget_reached`, exactly as a budgeted session started any other way would.

**State 3: raising the cap.** The team repeats the update with `"3000"` ($30). This morning's session is unaffected, since a deployment budget change reaches only the runs that start after it. The session that already exists keeps its original $20 limit, and the way to alter that limit is through the session itself. Tomorrow's run begins with $30.

**State 4: removing and restoring.** To drop the cap, send null:

```python
client.beta.deployments.update(deployment.id, budget=None)
```

The raw JSON form is `"budget": null`. Other interfaces write it as `budget: null` (TypeScript), `budget: nil` (Ruby), `.budget(Optional.empty())` (Java), `Budget = null` (C#) or `--budget null` (CLI). Removal isn't permanent: running the first update again restores a cap. That is a difference from sessions, where a removed budget cannot be set again.